**Q: An access token showed up inside a tool result in a session on our self-hosted Claude Managed Agents server. How far has it spread?**

Further than the session view. An MCP server can write an access token into an answer, such as a tool result, and the Managed Agents server doesn't always remove it. A token that stays in the answer joins the session history. From there it reaches your inference provider (the service that answers model calls), your workers, your database, the database's backups, and anyone who can read the session.

Deleting the session through the API removes its history from your database, but the delete doesn't reach copies elsewhere, such as database backups.